GitHub sync is how Claude plugins work with version control. A plugin is a package of skills and connectors that is distributed to specific teams or a whole organization. To use the sync, the organization connects a private GitHub repo as a plugin marketplace. Changes then merge through the organization's normal pull request (PR) process and auto-sync to users.